An administrator on Claude Platform on AWS can script the management of workspaces, external keys and telemetry destinations, and can retrieve figures from the Usage and Cost Analytics API. A call such as `GET /v1/organizations/workspaces` falls within that scope. Those four route groups are the entire portion of the Admin API available on Claude Platform on AWS, so automation that depends on any other Admin API route will not work there.